**Q: How do I get Claude API spans to appear inside my application's own OpenTelemetry traces? I assumed I'd need to link them by hand.**

With the Anthropic SDK, you connect them by where you make the call: call the SDK from inside one of your own spans. A span is the trace record of one operation, and spans can contain other spans. The result has three levels. Your span is outermost, it contains the SDK span, and the SDK span contains the API span.

In Ruby, with `tracer` as your OpenTelemetry tracer:

```ruby
tracer.in_span("summarize_issues") do
  # ... call the Anthropic SDK here ...
end
```

Manual injection of trace context into request headers is the approach for raw HTTP or another client, where the SDK is not used.